A moving-day planner uses an agent on Claude Managed Agents to find van rentals and storage units. Two complaints recur: search results come from the wrong city, and fetched pages are far longer than the task needs. The developer has been patching both with extra prompt text.

The August 19, 2026 update added a tool-specific option for each. In the `configs` array of `agent_toolset_20260401`, where each entry is identified by its `name`, the `web_search` entry accepted `user_location` and the `web_fetch` entry accepted `max_content_tokens`. Each option belongs to its own tool, so the location goes on the search entry and the token figure on the fetch entry.

In the typed SDKs, `configs` entries became per-tool types, so code that builds these entries may need updating. Requests passing only `name`, `enabled`, and `permission_policy` continued to work.